A problem that won't recur gives future Claude sessions nothing to act on, and a note about it only clutters CLAUDE.md, the project's memory file. A remark that commit abc123 repaired a login button that didn't work is a case in point. For these two reasons, one-off fixes appear among the things not to add in update-guidelines.md, the reference file of the claude-md-improver skill in Anthropic's CLAUDE.md Management plugin.